A reminder bot at a podcast network is supposed to message whoever created a Claude key shortly before it expires. Its developer also wonders whether he can recover a lost secret from the same data.

The Compliance API's effective organization settings endpoint (`GET /v1/compliance/organizations/{org_uuid}/settings`) supplies the metadata in its `api_keys` array, with one entry per Compliance Access Key:

```json
{
  "type": "compliance_api_key",
  "id": "apikey_01Hx7k2mP9nQ4rS6tU8vW0xY",
  "name": "Compliance Export Key",
  "scopes": ["read:compliance_activities", "read:compliance_org_data"],
  "is_active": true,
  "created_at": "2026-03-14T09:30:00Z",
  "created_by_id": "user_01Jz3a4bC5dE6fG7hI8jK9lM",
  "expires_at": null
}
```

The bot reads `expires_at` for timing, allowing for `null` as in this entry, and `created_by_id` for the recipient. That field holds the ID of the user who created the key, or `null`, so the bot needs a fallback contact. Recovering the secret isn't possible here, because the key's secret value is never returned.